`message_start` and `message_stop` play separate roles when streaming on a Claude message thread (Messages API beta, header `message-threads-2026-08-12`). The first delivers the response `id`; the second marks the point after which that `id` may be continued. A continue request sent between them can return a 404. If the stream of a continue request drops before `message_stop`, send that same continue request once more. When the retry returns `thread_already_continued` or `thread_continue_in_flight`, replay: send the full conversation from your own copy in a new create request.